**When slower file access is an acceptable price for isolation**

A Claude Code or Agent SDK deployment that serves multiple tenants or handles untrusted content often gains enough from extra isolation to justify some slowdown. How much slowdown comes with syscall interception varies widely. Heavy open/close patterns in file I/O intensive work can run up to 10-200× slower, and simple syscalls are about 2× slower. CPU-bound computation sees roughly 0% overhead, since no syscalls are intercepted. These figures describe gVisor, the technology that intercepts a container's system calls in userspace.